**Resuming a conversation after summarizing its beginning**

Resuming a partly summarized Claude API conversation means building a message list that opens with the summary block and closes with whatever the user says next. Between those two go the recent turns that were held out of the summary. They need no cleanup or editing: copy them from the history unchanged, thinking blocks included. This arrangement is how keep-tail compaction continues a conversation. The feature is in beta, and the resumed request carries the `compact-2026-09-04` header.